**Do I need a case for every kind of streaming event?**

*I was told a Go program streaming from the Claude API has to handle every event type explicitly. All I want is the reply appearing on screen as it arrives. Is that really required?*

Printing text takes one event type and one delta type. Match `anthropic.ContentBlockDeltaEvent`, then match its delta (the piece of new content that the event carries) as `anthropic.TextDelta`, and print the `Text` field:

```go
for stream.Next() {
    event := stream.Current()
    switch eventVariant := event.AsAny().(type) {
    case anthropic.ContentBlockDeltaEvent:
        switch deltaVariant := eventVariant.Delta.AsAny().(type) {
        case anthropic.TextDelta:
            fmt.Print(deltaVariant.Text)
        }
    }
}
```

Events and deltas of any other type match no case in this loop, so they are skipped. The `stream` comes from the Go SDK's `client.Messages.NewStreaming`, and `stream.Err()` should be checked once the loop ends.